**Design note: recommended default or specific model for a Claude Enterprise organization**

The model dropdown under Default model, in Organization settings > Models, offers two options for the model that members' new conversations start on. Either choice is saved with "Save changes."

*"Use Anthropic's recommended default."* The default tracks Anthropic's recommended model and updates automatically when new models are released. One feature is given up: "Always start with the default model and effort level," the switch that starts each new conversation on the default model and default effort level instead of the user's last-used model, isn't available with this option.

*"Choose a specific model."* The admin names the model, picking from those enabled under Model access on the same page. A model that isn't enabled there can't be selected. This option makes the always-start switch usable: select the model, turn on the switch, and click "Save." Version changes can still happen, because the default may move to a newer version of the chosen model after its release. The organization sees the date on the Models page ahead of time and can opt out of that update.

*Effort is a separate choice.* The effort level dropdown, also under Default model, sets the effort level for new conversations on the organization default model. It has a similar split: "Use Anthropic's recommended default effort" changes automatically along with the recommendation, and the alternative is to pick a level from the list. Check the list after choosing a model, since available levels differ between models and some models don't support effort level settings.

*Outcome.* An organization that wants every conversation to reset to the default needs a specific model. One that wants to follow new model releases automatically can use the recommended default.